A media archivist at a university copies lecture recordings from Zoom to the department's storage bucket. Now and then one transfer fails, and she has to notice the gap and rerun the script by hand. She wants the script to try again by itself.

The Recording Download Pipeline guide in the partner-built Zoom plugin, found in the anthropics/knowledge-work-plugins GitHub repository, handles this with the Node.js package `async-retry`. The guide's `uploadToS3` function downloads one Zoom cloud recording file and uploads it to Amazon S3. A second function, `downloadWithRetry`, wraps that call in `retry`, so a failed download can be attempted again. In this shortened version, the guide's error handling and logging callback are left out:

```javascript
const retry = require('async-retry');

async function downloadWithRetry(file, meetingUuid) {
  return await retry(
    async (bail, attemptNumber) => {
      console.log(`Attempt ${attemptNumber} for ${file.file_type}`);
      return await uploadToS3(file, meetingUuid);
    },
    { retries: 3, factor: 2, minTimeout: 1000, maxTimeout: 10000 }
  );
}
```